A weekly report that needs a few changes doesn't call for a new conversation: the user looks over Claude's output and requests edits right there. To have the report produced repeatedly, the user asks Claude to put that task on a schedule, which works only when their organization has enabled scheduled tasks for them. Both options are part of unified Claude, the single chat and Cowork experience in Claude Enterprise.